Nearly every reply from Claude Fable 5.2 is preceded by thinking once effort reaches a certain level. Adaptive thinking is always on for this model, and the effort parameter sets how deep the thinking goes. If easy requests become too slow or costly as a result, a lower effort level for those turns is the remedy. The level where thinking comes before almost every reply is `high`, and the same holds for `xhigh` and `max`.